`Get`, `Update` and `List` on the Anthropic Go SDK's beta service `client.Beta.Organization.Workspaces` read and change workspaces. `Get` uses GET and `Update` uses POST, both on /v1/organizations/workspaces/{workspace_id}, and each returns a `*anthropic.BetaWorkspace`. Both take the workspace ID followed by their own params struct. `List` takes no ID. It calls GET /v1/organizations/workspaces and returns `*pagination.Page[anthropic.BetaWorkspace]`.

```go
client.Beta.Organization.Workspaces.Get(ctx context.Context, workspaceID string, query anthropic.BetaOrganizationWorkspaceGetParams) (*anthropic.BetaWorkspace, error)
client.Beta.Organization.Workspaces.Update(ctx context.Context, workspaceID string, params anthropic.BetaOrganizationWorkspaceUpdateParams) (*anthropic.BetaWorkspace, error)
client.Beta.Organization.Workspaces.List(ctx context.Context, params anthropic.BetaOrganizationWorkspaceListParams) (*pagination.Page[anthropic.BetaWorkspace], error)
```